`vault_ids:` on `client.beta.sessions.create` attaches vaults to a Claude Managed Agents session in the Ruby SDK. A vault stores credentials for MCP server URLs. This is where MCP authentication lives: the agent's `mcp_servers` declaration describes the server and contains no auth. The example identifies the agent with the typed hash form, which includes its ID and version.

```ruby
session = client.beta.sessions.create(
  agent: {type: "agent", id: agent.id, version: agent.version},
  environment_id: environment.id,
  async_tools: {type: "enabled"},
  vault_ids: [vault.id]
)
```